# Team chat: "Can we script the move, and can we move to Google Cloud?"

*Two engineers discuss their customer-owned Amazon S3 bucket, which stores data for Enterprise Frontier Safeguards (EFS, in beta).*

**Idris:** We're replacing the EFS bucket. Since we're at it, could the new one be a Google Cloud Storage bucket?

**Mei:** Not by just following the S3 steps. Anthropic limits the number of buckets, so a switch from S3 to Google Cloud Storage starts with a conversation with our Anthropic account team.

**Idris:** Then S3 to S3. What's involved?

**Mei:** Two things. We create and connect the new bucket, and then every workspace on the old bucket gets the new one selected and saved. If we were on Claude Platform on AWS, we'd have to ask the account team before any bucket change.

**Idris:** We aren't. Can I skip the Claude Console and use the Admin API?

**Mei:** Yes. For the first part, register the new bucket and activate it. For the second, send the attach request for each workspace with the new bucket's ID.

**Idris:** Some workspaces also send Transcripts and Safety Cases to the old bucket.

**Mei:** Look at `transcripts_storage` on those. Where it names the old bucket, put the new bucket's ID in it, in the same request as the attach.

**Idris:** And once the script finishes and I see objects in the new bucket, I delete the old one?

**Mei:** No. The change takes time to apply, and fresh Sealed Safety Data can keep going to the old bucket even after the new one has started filling. Leave the old bucket alone, and leave Anthropic's access to it alone. Dropping either one early can lose new data.